A gardening advice app in Ruby needs a forecast lookup where the place must always be given, while the temperature unit may be skipped and has only two valid values. The developer wants to declare these rules once, with types. For the beta tool runner in the Anthropic Ruby SDK, which executes tools that Claude calls, parameters are declared in a subclass of `Anthropic::BaseModel`.

Mandatory fields use `required` and skippable ones use `optional`. Each line gives a symbol, a type and a `doc:` description. A fixed set of choices is expressed with `Anthropic::InputSchema::EnumOf[...]`.

```ruby
class GetWeatherInput < Anthropic::BaseModel
  required :location, String, doc: "The city and state, e.g. San Francisco, CA"
  optional :unit, Anthropic::InputSchema::EnumOf["celsius", "fahrenheit"],
           doc: "Temperature unit"
end
```

A tool class inheriting from `Anthropic::BaseTool` then points to it with `input_schema GetWeatherInput`, and the SDK converts the declaration to JSON schema.